**The beta Models namespace, spelled per SDK language**

The beta Models namespace is the SDK entry point that lists and retrieves Claude models while sending an `anthropic-beta` header. In SDK releases built for Claude API version `2026-10-21`, the non-beta Models methods no longer accept beta names, so these calls belong here. Its spelling depends on the language:

| Language | Beta namespace |
|---|---|
| Python, TypeScript, Ruby | `client.beta.models` |
| C#, Go | `client.Beta.Models` |
| Java | `client.beta().models()` |
| PHP | `$client->beta->models` |

The option removed from the non-beta side is `betas`, written `Betas` in C# and Go and `.addBeta()` in Java.